# The xlsx Skill in the Excel Demo Agent

Anthropic's `claude-agent-sdk-demos` repository on GitHub contains an Excel demo agent, and that agent includes a skill named `xlsx`. The skill's instructions for Claude are in `excel-demo/agent/.claude/skills/xlsx/SKILL.md`. It covers spreadsheet creation, editing and analysis for files such as .xlsx, .xlsm, .csv and .tsv.

The skill's description names five situations in which it applies:

1. Creating new spreadsheets with formulas and formatting
2. Reading or analyzing data
3. Modifying existing spreadsheets while preserving formulas
4. Data analysis and visualization in spreadsheets
5. Recalculating formulas

Several rules govern the files that come out of this work. The first concerns errors: every Excel model must be delivered with zero formula errors. The skill names the error values it has in mind as #REF!, #DIV/0!, #VALUE!, #N/A and #NAME?.

A second rule applies when Claude updates an existing template. Claude is told to study the file's format, style and conventions and match them exactly, and never to impose standardized formatting on a file that has established patterns. Where the template's conventions and the skill's guidelines disagree, the template always wins.

The third rule carries the label "CRITICAL". Claude is to write Excel formulas in every case instead of calculating a value in Python and hardcoding the result into a cell. The skill gives its reason: the spreadsheet remains dynamic and updateable, and it can recalculate when the underlying data changes. All calculations fall under this rule, including totals, percentages, ratios and differences.